The DBA (database administrator) agent is a specialized agent included in the CockroachDB plugin for Claude Code. The plugin's marketplace listing describes it as having deep knowledge of CockroachDB distributed SQL internals. Four uses are named for it: diagnosing performance issues, reviewing schema designs, analyzing query plans and planning multi-region deployments. It comes with the plugin alongside the MCP tools, skills and safety hooks.